**One team on AWS, another on Google Cloud: how many compliance keys should I provision?** *Both need the Claude Activity Feed.*

None, provided those teams are on Claude Platform on AWS and Claude Models on Google Cloud (Anthropic managed). Such organizations don't create a Compliance Access Key or an Admin API key for the Compliance API. They read the Activity Feed and call the Safety Cases API through their own platform.

For Claude Platform on AWS, use the platform's base URL and credentials. For Claude Models on Google Cloud (Anthropic managed), use the platform's credentials and its base URL without the workspace. The pattern of sending a key in `x-api-key` to `https://api.anthropic.com` belongs to organizations that hold one of those two key types.